**Q: Three lines of async code, `anthropic` Python SDK 0.x. Which ones need touching for 1.x?**

```python
raw = await client.messages.with_raw_response.create(...)
print(raw.headers["request-id"], raw.text)
message = raw.parse()
```

The second and third. The first line stays as written, although `raw` is now an `AsyncAPIResponse`, whose body readers are coroutines. The 1.x version reads:

```python
raw = await client.messages.with_raw_response.create(...)
print(raw.headers["request-id"], await raw.text())
message = await raw.parse()
```

Line two gets two edits on one expression: `text` becomes a method call, and that call is awaited. The `raw.headers["request-id"]` lookup beside it is left alone, since headers are a plain attribute. Line three needs only the `await` in front of `raw.parse()`.